**Bug bounty rules for Anthropic: where are they? Came here from the claude-code-playground repo.**

Anthropic's Bug Bounty Program guidelines are on its HackerOne program page, at https://hackerone.com/anthropic. That is the location given by SECURITY.md, the security policy of the GitHub repository anthropics/claude-code-playground. The policy links to the guidelines there and does not reproduce them in the repository. HackerOne is also where Anthropic's security program is managed. The program page is a separate link from the HackerOne submission form, which the same policy names as the place to report a validated vulnerability.